A special education teacher wants to give one group both a word bank and a sentence starter for the first problem, and she is unsure whether these should be two boxes and where they belong on the page.

The `k12-lesson-differentiation` skill (anthropics/k12-teacher-skills) sets a strict block order within the sections of its tiered worksheets. For each task N there is at most one scaffold block, meaning one block of support for that task, and then the task itself, pulled by its key from the `shared` content of `differentiation.json`. Multiple supports are merged into one labeled block, and there are never two "Before Task N" blocks. A scaffold never appears after its target task, and nothing sits between a scaffold and its task. Her word bank and sentence starter would share one labeled block directly above Task 1.